# Passing an API key option again when resuming

An API key supplied as a request option on a call that stopped early will not carry into the request that continues the turn. On an Anthropic Go SDK message thread (beta), the resuming call needs `option.WithAPIKey` passed once more, and the same holds for other request options. One param behaves the same way, even though resumes reuse the stopped call's params in general: `FallbackCreditToken`.